**Fixing, reviewing, or preloading what an agent remembers**

An agent in Claude Managed Agents may have saved something wrong that later sessions will rely on. You might also want someone to review what it records, or to load formatting standards ahead of the very first session. All three jobs can be done by operating on the memory store (the beta feature for cross-session documents) directly through the API. In the Python SDK, the methods for listing, retrieving, creating, and updating memories are under `client.beta.memory_stores.memories`.